# Branching from an earlier message (TypeScript Agent SDK)

A fork in the TypeScript Agent SDK contains the entire transcript by default. To branch from an earlier point instead, pick the last message the branch should keep and find its `uuid`, either by reading the session with `getSessionMessages()` or by reusing a `uuid` you assigned to a streamed `SDKUserMessage`. The chosen message is itself included in the copy. Pass that identifier to `forkSession()` as `options.upToMessageId`.

```typescript
import { getSessionMessages, forkSession } from "@anthropic-ai/claude-agent-sdk";

// sessionId is the UUID of an existing session
const messages = await getSessionMessages(sessionId, { limit: 5 });
const last = messages[messages.length - 1];

if (last) {
  await forkSession(sessionId, { upToMessageId: last.uuid });
}
```